**Q: Can I set up a routine in a Slack group DM and have Claude Tag post the results in our team channel?**

No. A Claude Tag routine that you set up in a group DM (a Slack direct message among several people) posts its output in that group DM only.

The limit is broader than routines. When Claude works in a group DM, it can't post, reply, or react outside that group DM. Asking it from there to drop a summary in a channel, answer a channel thread, or add a reaction to a message elsewhere won't work. You can still set up the routine in the group DM if the people in that conversation are the intended readers of the output.